**Q: Last I knew, the built-in Microsoft 365 connector in Claude Desktop wouldn't accept a mailbox settings read permission. Is that still the case?**

That changed for third-party (3P) deployments in Claude Desktop v1.15962.0, released on 2026-06-25. The release updated the `scope` field of the Microsoft 365 built-in connector so that it accepted `MailboxSettings.Read`. If your memory of the restriction dates from an earlier version, check that the app is at v1.15962.0 or later, then use the value exactly as `MailboxSettings.Read` in the connector's `scope` field. Write scopes came separately: v1.19367.0 (2026-07-07) let administrators grant Microsoft 365 write scopes, including mailbox settings, through managed configuration.